Assessing a target or an indication can mean drawing on public resources and in-house records together. PubMed, ChEMBL, ClinicalTrials.gov and Open Targets supply the external side, and internal program files supply the rest. Anthropic names these five as the material from which Claude Science performs target and indication assessment, a use case that appears among the early-stage tasks in the Claude Science product guide.